A crossword-construction companion caps its history by lopping off the two oldest turns whenever a new clue is discussed. Sometimes the app inserts a one-line recap that it composes itself.

Both habits affect Claude API models with preserved thinking, such as Claude Haiku 5.5. When application code supplies the summary, or removes older turns without any summary, the thinking in the surviving turns is no longer valid. The developer must either strip the thinking from those kept turns or send `"drop_block"`.

Frequency matters, because every additional cut invalidates the kept turns' thinking again. Trimming two turns per clue repeats that loss constantly. A better schedule lets the history grow and then removes a large portion in one step, rarely. To keep recent turns together with their thinking, on-demand compaction has the API write the summary, under its conditions for kept thinking.